During a busy afternoon, a ferry-timetable checker restarts its entire job at the first hint of throttling, throwing away work that would have finished.

The checker runs on Claude Managed Agents with dynamic workflows (beta), where a workflow run spreads an agent-written program's work across session threads. When a thread's model request is rate limited or the model is overloaded, that thread's own stream can get a `session.error`. Its type is `model_rate_limited_error` or `model_overloaded_error`. The type alone doesn't say whether the thread survived, so the developer should branch on `retry_status.type`:

* `retrying`: the server is retrying the request and the thread is still working, so no restart is needed.
* `exhausted`: the thread has failed. If the workflow lets that failure end the run, the run ends with `program_error`, which doesn't name the cause.